Researchers who have new single-cell data and an already trained reference model can place the new (query) cells onto that model instead of training again from scratch. The method for this is scArches, short for single-cell architecture surgery. Anthropic's knowledge-work-plugins repository on GitHub documents it within the bio-research plugin, where the scvi-tools skill carries a reference file on the subject named `scarches_mapping.md`.